Before looking for a Claude shortcut to put on an Android home screen, check which Android version the device runs. Version 8.0, known as Oreo, is the minimum, and newer releases qualify too. That requirement applies to the Claude Android widget, which lets people begin a conversation, photograph something for Claude, or dictate by voice with one tap.